**Q: My script for creating a customer's workspace came back with `baa_confirmation_required`. What now?**

Switch to the Claude Console for this workspace. When the Claude Platform Admin API returns `baa_confirmation_required` on a request to create a customer-linked Enterprise Frontier Safeguards (EFS) workspace, the way forward is to create that workspace in the Console.

Go to the Workspaces page and follow **Create workspace**. Select **Use this workspace exclusively for one of your customers** and **Enterprise Frontier Safeguards**, pick the customer's bucket for both storage settings, and choose their key if you registered one. Those choices correspond to `user_profile_id`, `safeguards_storage`, `transcripts_storage`, and `external_key_id` in the API request.